Attendee Actions in the Zoom Events API is a group of four endpoints, two for events and two for sessions. The Zoom plugin for Claude lists their granular OAuth scopes in its oauth reference:

| Endpoint | Base scope |
|---|---|
| List event attendee actions | `zoom_events:read:list_attendee_actions` |
| Update event attendee actions | `zoom_events:update:batch_attendee_actions` |
| List session attendee actions | `zoom_events:read:list_session_attendee_actions` |
| Update session attendee actions | `zoom_events:update:batch_session_attendee_actions` |

Each base scope also has a variant ending in `:admin`.